An organization that wants a ceiling on what it spends with Claude can set one on the Team plan. The cap can cover the entire organization, and limiting a particular user's spending is possible too, though only where per-user caps are available. The Claude Team plan feature that provides these spending caps is called spend controls.